A well-designed Model Context Protocol (MCP) server, which exposes a system's capabilities to agents, is what Anthropic recommends building when the goal of an integration is to have production agents in the cloud reach that system. Anthropic adds that every integration built on MCP strengthens the ecosystem. It names two effects: fewer edge cases to solve alone and fewer bespoke integrations to maintain.